**Q: Before I write any code: what has to be switched on for single-turn system messages, and is it limited to fewer models than the ordinary mid-conversation ones?**

Turn-scoped system messages (`role: "system"` messages with `clear_at: "next_user_message"` in the Claude Messages API) are in beta, and each request using them must send the beta header `mid-conversation-system-clear-at-2026-08-21`. With the Python SDK, that means `client.beta.messages.create(..., betas=["mid-conversation-system-clear-at-2026-08-21"])`.

Availability isn't narrower. The beta covers the same models as other mid-conversation system messages, such as `claude-opus-5-6`, `claude-sonnet-5-6`, `claude-haiku-5-5` and `claude-opus-4-8`. The platforms also match: the Claude API, Amazon Bedrock (on bedrock-runtime, through InvokeModel only, not Converse), Claude Platform on AWS, Claude Models on Google Cloud, and Microsoft Foundry.